The `thinking-binding-controls-2026-08-01` beta header reports thinking blocks that the API dropped. Blocks from Claude Fable 5.2 and Claude Mythos 5.2 work only in the account that produced them or a linked account, and they are dropped when another account sends them. With the header, on the Claude API and Claude Models on Google Cloud (Google managed), the response lists each such block in `input_transformations` with `reason: "organization_binding_mismatch"`.